`science` is the `product` value for Claude Science in `GET /v1/organizations/analytics/cost_report`, the legacy cost report available to Claude Enterprise organizations with a `read:analytics` API key. One exception affects how to read it: use of the Claude Science plugin in chat and Cowork can be reported under `chat`, `cowork` or `chat_cowork_unified` instead of `science`.